**I've signed plenty of AWS requests with curl's `--aws-sigv4` flag. What service name goes at the end of the string when I list sessions on Claude Platform on AWS?**

Use `aws-external-anthropic`. For the beta List Sessions endpoint (`GET /v1/sessions`), which returns Managed Agents sessions, the complete SigV4 signing string is:

```bash
--aws-sigv4 "aws:amz:$AWS_REGION:aws-external-anthropic"
```

The string has four colon-separated parts: `aws`, `amz`, your region, and the service name. An easy way to remember the last part is that it matches the first label of the hostname you are calling, `aws-external-anthropic.$AWS_REGION.api.aws`. Pair the flag with `--user "$AWS_ACCESS_KEY_ID:$AWS_SECRET_ACCESS_KEY"` so that curl has the credentials to sign with.